`terraform plan` looks healthy for a new hire at a theater-costume rental shop, but applying her small edit to the fitting-advice agent is refused. A colleague applies the same file without trouble.

The difference is who is signed in. With the Anthropic Terraform provider on the Claude API, a login acts with the person's own role. A lower role, such as user or billing, can read the agents, deployments, vaults, vault credentials and environments of Claude Managed Agents. The API refuses to create, change or destroy them for that role.

Those changes need at least a developer role, which can come from either of two places: the organization, or the workspace that the login acts in. At the workspace level, Workspace Limited Developer also counts, so that role in the shop's workspace is enough for her edit.